**How to narrow an Anthropic federation rule for a GKE workload**

This procedure applies to a workload on Google Kubernetes Engine (GKE) with Workload Identity that reaches the Claude API through Workload Identity Federation. The workload exchanges a Google-signed identity token for a Claude API access token, and a federation rule in your Anthropic organization controls which tokens are accepted. The goal is a `match` block with the narrowest scope that still fits the use case.

1. **Identify the account exactly.** Enter the Google service account's full numeric unique ID in `claims.sub`. Leave `subject_prefix` out, since it should never be applied to Google tokens.
2. **Add the address.** Set `claims.email` as well, so that the ID and the readable address must both match.
3. **Fix the audience.** Copy into `audience` the exact string that the workload sends when it asks the metadata server for a token. The rule then turns away tokens that were issued for other consumers.
4. **Limit the project.** For tokens requested with `format=full`, add a `condition` that confines the rule to the nodes of one project.

The first three steps produce this block:

```json
"match": {
  "audience": "https://api.anthropic.com",
  "claims": {
    "sub": "104892101234567890123",
    "email": "inference-worker@my-project.iam.gserviceaccount.com"
  }
}
```

The fourth step uses an expression such as:

```text
claims.google.compute_engine.project_id == "my-project"
```

Repeat the procedure for each environment instead of sharing one rule. When production and staging have a rule each, you can revoke one of them and the other is unaffected.